Photos of handwritten menus go into a restaurant tool, and Claude turns them into HTML pages. The owner is asked to approve the automatic grading but has seen neither the photos nor the pages, only scores.

In the build-eval workflow (`/claude-api build-eval`), such files are case artifacts: input PDFs or images, generated HTML, SVG or plots, and files the model wrote. How they reach the reviewer depends on the kind of `report.html`:

- **Full viewer:** the `attachments` slots are filled, and the artifacts render in the Transcripts tab.
- **Lite report:** the artifact paths are named separately, in the message that hands over the report.

Either step happens before sign-off is requested, because nobody can approve grading whose raw material they haven't read. With photo and page in view, the owner can check whether a well-scored menu kept its prices.